A developer who needs Claude's help with a Zoom integration, whether sketching the plan, writing it, or tracking down a bug, can find a plugin for that purpose in the Claude plugin marketplace. The work it addresses spans REST APIs, SDKs, webhooks, bots, and MCP workflows. Its name is the Zoom Plugin, and the marketplace page for it is claude.com/marketplace/plugins/zoom-plugin.